"We never set `thread` anywhere," says the developer of a TypeScript agent that schedules solar-panel installations. Still, when Claude refuses a step in the middle of the tool loop, the attempt on the backup model fails with `thread_fingerprint_mismatch`.

The thread comes from the Claude SDK's tool runner, which uses a message thread by default. A message thread keeps one model. The backup attempt comes from the client-side fallback middleware (beta), `betaRefusalFallbackMiddleware()` in TypeScript, which retries a request that stopped with `stop_reason: "refusal"`. It changes `model` for the retry and keeps `thread`, so retrying a continue request fails with that error.

Turn off the tool runner's thread whenever the runner is combined with this middleware, so that requests go out without `thread`. The same rule covers hand-written calls in any SDK that has the middleware: leave `thread` off the request.